Ten-minute tokens with developer scope in a workspace, granted to a single AWS role: one federation rule in Claude Workload Identity Federation (WIF) expresses all of that. The lifetime is `"token_lifetime_seconds": 600`, the scope is `workspace:developer`, the role is `inference-worker`, and the target is an Anthropic service account.

```json
{"name": "prod-inference", "issuer_id": "fdis_...", "match": {"subject_prefix": "arn:aws:iam::123456789012:role/inference-worker", "audience": "https://api.anthropic.com"}, "target": {"type": "service_account", "service_account_id": "svac_..."}, "workspace_id": "wrkspc_...", "oauth_scope": "workspace:developer", "token_lifetime_seconds": 600}
```

Anthropic's example rule with these values for AWS STS tokens is named `prod-inference`.